**Two errors for one unreachable host**

A ski resort's developer first entered the office server's internal IP address as the endpoint for prompt checks and got one error. He replaced it with a hostname pointing to the same machine and got a different one.

Both attempts fail because Inference hooks, a Claude Enterprise feature, need an AI security server on a publicly routable host. The error name depends on how the address is reached:

- `DlpWebhookDisallowedAddressError` appears when the URL's host is itself a private or internal IP address, an IPv6 address, or `localhost`. It counts toward the circuit breaker, which stops enforcement after sustained failures, except in shadow mode, where no error counts.
- `DlpWebhookTransportError` appears when a hostname resolves to such an address. It doesn't count toward the breaker.

The fix is to host the server publicly on a domain you control, with an `https://` URL on port 443.